**`search_result`: the Claude API block for text you retrieved yourself**

The `search_result` block is how the Claude API accepts passages that came out of a developer's own retrieval step. Its job is to support RAG (retrieval-augmented generation) with citations: the passages go in as blocks, and the cited text is returned alongside the answer. Two locations accept it, a user message and a tool result. In the Anthropic Go SDK, the block is described by `anthropic.SearchResultBlockParam`, and the cited text appears in the `Citations` field of each response `TextBlock`.